# Comparison: Claude Data and Claude Design flags in the Compliance API

Similar names make a few booleans in the Compliance API's effective organization settings easy to confuse. All of them come from `GET /v1/compliance/organizations/{organization_id}/settings`.

**Certifying versus live sharing.** Both flags sit under "Data" in organization settings, and they control different things.

`claude_data_certified_queries_enabled` ("Certified queries") is about trust. It reports whether the organization can certify Claude Data queries and artifacts as trusted. It has a prerequisite: an admin must choose a plugin to store the queries before any can be certified. A false value does not hide stored queries from Claude, which can read them wherever that plugin is installed.

`claude_data_live_sharing_enabled` ("Live sharing") is about whose access runs a query. It reports whether an editor can let viewers in the organization run a Data artifact's queries with the editor's connector access, so that they see results without having access to the data source themselves. A true value might still be blocked by Access Transparency or by organization-wide zero data retention.

**Standalone designs versus design artifacts.** If a member cannot open projects in standalone Claude Design, the flag to read is `claude_design_enabled`, whose admin setting is "Enable for your organization", for Claude Design. If the design is an artifact, read `artifact_type_design_enabled` instead, which reports whether members can create artifacts of Anthropic's built-in Design type.